Noor manages monitoring for a research lab that runs Claude Code sessions on its own Linux machines. She wants capacity and session counts in Prometheus and has begun sketching a custom exporter, plus a request to open another port.

Neither is needed. In a Claude Code self-hosted environment (public beta on Team and Enterprise plans), each runner, the process that executes cloud sessions, serves Prometheus metrics itself:

```
GET /metrics
```

The endpoint shares a port with `/healthz`, namely the runner's configured health port, so Noor points her scrape job at that port on every runner. The series she wants include `claude_code_self_hosted_runner_capacity` for the configured `--capacity` and `claude_code_self_hosted_runner_active_sessions` for sessions currently running.